**Anthropic sent us a private offer. Where in the Claude Platform on AWS sign-up does it come in, and which should happen first, accepting or signing up?**

The AWS Console finds it for you. When your organization has a private offer from Anthropic, the console looks it up during Claude Platform on AWS sign-up and prompts you to accept it in AWS Marketplace, which is where acceptance takes place.

On ordering: if you're moving from an existing Anthropic organization and the move involves a private offer, complete sign-up before the offer is accepted. Keep in mind that the discount runs from acceptance onward and isn't retroactive, so usage incurred before you accept isn't discounted.